**A session that starts normally but whose main model has no advisor**

A Claude Code session can launch without an error and still leave its main model with no advisor, the second model of the deprecated advisor tool. One cause is rank: an advisor has to rank at or above the main model. When the requested model is a valid advisor but sits lower, Claude Code opens the session and runs the main model alone, and background sessions behave the same way. A model that can't advise at all, such as Haiku 4.5, is different and makes a non-background launch exit. Both behaviors apply to the model passed to `--advisor`.